Imagine an admin agreeing to the zero data retention (ZDR) terms in Anthropic's Verification Portal before anyone has sorted eligible customers from the rest. Under one arrangement, that acceptance alone activates ZDR access to the covered Claude models, across all workspaces that don't have 30-day retention in the organizations serving the company's customers. Reading "Separate eligible traffic" ahead of time is therefore the advice for any company that has this arrangement, which is called Legacy ZDR.